Each week, Olu saves a private copy of the specification his Model Context Protocol (MCP) server follows, afraid that someone will rewrite it underneath him.

If the extension is Stable, the copies are unnecessary. Under SEP-3392, the MCP Extension Lifecycle created 2026-09-25, a Stable extension is published as revisions keyed to core protocol revisions, with a dated snapshot sitting beside a directory for proposed changes:

```
specification/stable/<name>/2026-07-28/
specification/stable/<name>/draft/
```

A published revision such as `2026-07-28/` is immutable, so Olu can build against that snapshot directly. He may still see its text change in one way: editorial fixes that do not change the requirements on any implementation MAY be made to a published revision at any time. Anything that changes requirements goes into a new revision instead.